**Promptable offerings and Claude Opus 5.6 with zero data retention**

Promptable offerings are the use that triggers extra terms for Claude Opus 5.6 with zero data retention. This applies to organizations with an Anthropic account team and to organizations using Claude through a cloud provider. Before using the model that way, they must accept the Platform Zero Data Retention terms, unless terms they already signed cover the model. Their own internal use and their non-promptable offerings need no additional terms with Anthropic once the Anthropic account team has confirmed eligibility.